**Returning text and parts from a tool-enabled chat helper on Amazon Bedrock**

A Python chat helper that hands back only Claude's text drops the `toolUse` part, the structured request naming a tool and its arguments. With tools enabled on the Amazon Bedrock Converse API, the helper should give its caller two things: the first part's text and the complete list of parts. Inside the helper, with `params` holding the request:

```python
response = client.converse(**params)
parts = response["output"]["message"]["content"]
text = response["output"]["message"]["content"][0]["text"]
return text, parts
```

Both values come from `response["output"]["message"]["content"]`.